A solar installer's proposal agent delegates roof measurements to a helper. The developer also wants it to consult another model partway through a tricky system design, and has started adding that model to the helper list.

In Claude Managed Agents (beta), what an agent consults mid-turn is an advisor. In a `multiagent_20261001` block the advisor is not a roster entry, so it does not go in `subagents.predefined_agents`, the list of agents to delegate to. It has its own `advisor` member. In Python, with `advisor_model` holding the chosen model ID:

```python
multiagent = {
    "type": "multiagent_20261001",
    "subagents": {"type": "enabled", "predefined_agents": [roof_agent.id]},
    "advisor": {"type": "enabled", "model": advisor_model},
}
```

When moving an agent off the older `coordinator` type, an advisor entry likewise becomes this `advisor` member. Advisor models are not available on Amazon Bedrock, which accepts only the `coordinator` type.